**When plain HTTP is accepted at `/login`, and what to do otherwise**

Only `localhost`, `127.0.0.1` and `::1` can be used with an `http://` origin when Claude Code signs in. Every other host needs TLS, reachable from laptops and also from sign-in browsers, which load the device-verification page from that same listener. An ingress can terminate TLS, or the server can hold a certificate configured under `listen.tls`; in both designs `listen.public_url` carries the external origin. These settings belong to the `gateway.yaml` of Claude apps gateway.